**`ANTHROPIC_BASE_URL`, `--base-url` and proxies that handle the key**

`ANTHROPIC_BASE_URL` and `--base-url` can point the `ant` CLI at a proxy or gateway in front of the Claude API. If that intermediary reads or sets `X-Api-Key`, the move to API version `2026-10-21` affects it, because the CLI and the Anthropic SDKs then send `Authorization: Bearer <key>`. You either change the proxy to work with `Authorization`, or have the client send the key in `X-Api-Key` yourself. The same pair of options applies to SDK traffic.